**Step numbers that agree across controls files**

Step 4 in a flowchart should mean what step 4 means in the process narrative and in the risk and control matrix. With Claude Cowork, that agreement comes from how the work is requested: all three deliverables are named in the same message, which keeps them consistent. The practice is to ask for related outputs in one prompt.